`session.send` and `session.receive` stubs, hooks that answer in Claude Code's place during a mod test, return the event's result rather than `{ value }`. In the `session.send` stub, `e.to` is a string even if the mod passed `{ sessionId }`. The test fires `session.receive` itself through its `$` object, giving an `origin` and the `text`.

```typescript
on('session.send', () => ({ isDelivered: true }))
on('session.receive', ($, e) => ({ text: e.text }))
const text = 'hello'
await $.session.receive({ origin: { kind: 'peer-send-message' }, text })
```